**Q: First three default categories in product-legal's launch-review, and when is each skipped?**

The launch-review skill in Anthropic's claude-for-legal repository uses its default framework when a team has none, and each of these categories has a key question and an auto-skip condition. Category 1, contractual commitments, asks whether the launch conflicts with any customer-facing promise, such as terms of service (ToS), a service level agreement (SLA) or marketing. It is skipped if there are no customer-facing changes. Category 2, privacy, asks about new data collection, a new purpose or new sharing, and is skipped if there are no data changes. Category 3, security, asks about new attack surface, new data at rest or new access patterns, and is skipped if the launch is UI-only with no backend change.